Before approving a weekly briefing for his team, a head of corporate development wants to know what will appear on it and in what order. He needs the big numbers near the top and the sourcing at the bottom.

The slide from the funding-digest skill in the S&P Global plugin (anthropics/financial-services) has five parts, read from top to bottom:

1. A header titled "DEAL FLOW DIGEST" with the period, the sectors and the date.
2. A row of four stat cards, which are large-number callouts.
3. A Key Takeaways section, where each line starts with a company logo.
4. A Top Deals table.
5. A footer with a source line naming S&P Global Capital IQ, followed by the AI disclaimer, "Analysis is AI-generated — please confirm all outputs".

Headline totals come first, the interpretation sits in the middle, and the deal details follow as reference.